# Worked example: an approval workflow on the Claude Tag API

An IT team on a Claude Enterprise plan turns Claude on in each Slack channel that its approval system accepts. It uses the Claude Tag API, which is in beta. Every call sends `x-api-key: $ANTHROPIC_API_KEY`, `anthropic-version: 2026-10-21` and `anthropic-beta: experimental-claude-tag-2026-10-21`.

**Is the channel known?** A request arrives for Slack channel `C05HJKL6MNP` in workspace `T01ABCD2EFG`. The system has no Claude Tag `id` on file, so it searches by Slack's IDs:

```
GET https://api.anthropic.com/v1/organizations/claude_tag/slack_channels?slack_workspace_id=T01ABCD2EFG&slack_channel_id=C05HJKL6MNP
```

The `data` field comes back empty, so this channel isn't set up yet. Had it been, `data` would hold it.

**Setup.** The system sends `POST /slack_channels` with the Slack IDs, `enabled` set to `true`, and some instructions. The response is an error whose code starts with `slack_channel_set_up_`. That prefix means the channel was created but the settings didn't save, so the team corrects them and sends the request once more. Repeating it is safe: an existing channel receives the settings and is returned as is. Someone in the channel still has to add Claude in Slack.

**Later life.** With the `slch_` ID saved, the system reads settings through `GET /slack_channels/{id}` and edits them through `POST /slack_channels/{id}`. `GET /slack_channels` also lists the workspace's channels. The workflow leaves out `DELETE /slack_channels/{id}`, which removes a channel permanently.

**One more branch.** The error handler also recognizes `compliance_configuration_restricted`. That code says the organization can't make the requested change, for example because it uses zero data retention, so the handler reports it to an administrator.